Tom, a backend engineer, starts Claude Code on a train with patchy Wi-Fi and sees a warning that his company's settings didn't load. He worked at the office that morning and wants to know whether the company rules still apply.

The rest of the "Remote managed settings failed to load" line tells him which policy the session runs on. When Claude Code can't fetch the organization's server-managed settings but has settings cached from an earlier successful fetch, it runs the session on that cached policy, and the line reads `using cached policy`. One exception applies: the withheld environment variables are not part of what the session uses from the cache. If something that depends on an environment variable behaves differently, Tom can check that the laptop reaches `api.anthropic.com` and run `/status` for the full diagnostic.